**Keeping a long-running agent within its context limit**

An agent that runs for a long time accumulates messages and risks using up its context. Anthropic's answer, described on September 29, 2025, is automatic summarization: as the context limit gets close, earlier messages are condensed into a summary so the agent can keep going. The mechanism is built on the compact slash command from Claude Code and is offered in the Claude Agent SDK as its compact feature.